# Four mistaken beliefs about Claude Compliance API errors

**"Any 403 on a delete means that my key lacks a scope."** Consider this `permission_error` message from a project delete:

```text
The project's organization has compliance settings under which only an API key created in that organization can delete this kind of project. Nothing was deleted.
```

Its cause is the organization's compliance settings, and scopes play no part. The file delete phrases the same refusal in other words, so a client should test `error.details.error_code` and leave the sentence unparsed.

**"A refused delete proves that the project survives."** For a project in the new projects experience, an `organization_compliance_restricted` 403 or a 403 with no error code can arrive after an earlier call already deleted it. The reverse inference fails too: the API does not return every such project, so a 404 does not prove that the project or its files are gone.

**"An old key can be upgraded."** A Compliance Access Key's scopes are fixed at creation. One whose error reads `Got: ['read:compliance_org_settings']` holds only a retired scope and fails on each call to the organization settings endpoint. Create a key with `read:compliance_org_data`, switch the integration over, and delete the old key last. Keys that already carry `read:compliance_org_data` need no change.

**"A 404 on a local session means that the session ID is bad."** Local sessions are those that run on users' machines. The message `Local sessions are not available.` has nothing to do with the ID. Every local session call, the list included, returns it while those endpoints are unavailable to the parent organization. The condition can be temporary, so queued IDs should stay in the queue.